**Q: A colleague warned me that asking policy-monitor in privacy-legal about a half-formed idea kicks off a long questionnaire. True?**

No. Direct query mode, where you give the policy-monitor skill a description of a proposed new practice, is meant to be fast. The skill, from the privacy-legal plugin in anthropics/claude-for-legal, tells Claude that if the description is vague, it should ask one clarifying question before proceeding. It says explicitly not to run a long intake. Once that single question is handled, the workflow moves on to comparing the proposed practice with the current privacy policy. A clear description that covers the data, the purpose and the parties involved doesn't trigger the vague-description condition in the first place.